**Default JSON responses from the Claude API**

A default JSON response, as shown in the Claude Academy course "Building with the Claude API", may hold correct JSON inside a markdown code block with a sentence of explanation after it:

````markdown
```json
{
  "source": ["aws.ec2"],
  "detail-type": ["EC2 Instance State-change Notification"],
  "detail": {
    "state": ["running"]
  }
}
```

This rule captures EC2 instance state changes when instances start running.
````

In a web app that generates AWS EventBridge rules, users cannot copy this whole response. They have to select the JSON portion by hand.